`destructiveHint` is an optional boolean among the `ToolAnnotations` that describe a tool to clients in the Model Context Protocol (MCP) specification, version 2026-07-28. Set to `true`, it indicates that the tool may perform destructive updates to its environment. Set to `false`, it indicates additive updates only. Its default is `true`, and it has meaning only when `readOnlyHint == false`, that is, when the tool is not marked read-only. The value is an unguaranteed hint.

```json
"annotations": {
  "readOnlyHint": false,
  "destructiveHint": true
}
```